"Tested branch: None" appears in the sign-off messages that a subtitling company's Python bot posts after dry-running plugin content for Claude Enterprise. Reviewers cannot tell what was examined.

The bot prints `ref` from the Plugins API's validation report. That field gives the name of the branch read, and it is `null` in three cases: an archive was validated, a commit SHA was requested, or no branch was named and the default branch was read. The field that identifies the validated commit is `commit_sha`.

```python
client = anthropic.Anthropic()

report = client.organization.plugin_marketplaces.validate_repository(
    repository_url="https://github.com/example-org/claude-plugins",
)
print(f"commit: {report.commit_sha}, branch: {report.ref}")
```

Archives call for more caution. For a `.zip` downloaded from a Git host and sent to `validate_archive`, `commit_sha` is the commit that the host recorded in the ZIP file's comment field, if there is one, and it is not verified.